Told by community leaders to stay away from a contributor she had argued with, a support engineer considers sending that person a direct message on social media to smooth things over. The platform has nothing to do with the anthropics/claude-tag-plugins repository, so she assumes it is allowed.

It is not. She is at Warning, level 2 of the four Community Impact Guidelines in that repository's Code of Conduct, which covers a violation through a single incident or series of actions. The consequence is a warning with consequences for continued behavior. For a specified period there is to be no interaction with the people involved, including unsolicited interaction with those enforcing the Code. The restriction includes community spaces as well as external channels like social media. Violating these terms may lead to a temporary or permanent ban.